**`"*": "blocked"` as a deny-by-default `toolPolicy`**

`"*": "blocked"`, combined with exact `"allow"` entries for approved tools, gives a managed MCP server a deny-by-default posture in Claude Desktop on 3P (third-party deployments). The pattern goes in the `toolPolicy` of a `managedMcpServers` entry and is supported in Code sessions too. It doesn't work on a marketplace plugin's own server, where the wildcard `"blocked"` outranks an exact `"allow"`. The approved tool name below is a placeholder.

```json
"toolPolicy": {
  "*": "blocked",
  "approved_tool": "allow"
}
```